# Tutorial: three decisions behind a fail-fast wrapper for Claude fast mode

Suppose a live captioning tool prefers a standard-speed reply now to a fast mode reply (`speed="fast"`) later. Its Python SDK wrapper rests on three decisions.

**Decision one: don't wait.** A `max_retries` of `0` on the initial fast request skips the SDK's automatic retries, so a rate limit error surfaces at once.

**Decision two: resend slower.** The wrapper catches `anthropic.RateLimitError`, deletes `speed`, and calls again. If the request wasn't fast, there is nothing to drop and the error is raised. On Claude in Microsoft Foundry, where requests leave out `speed` and the deployment fixes it, this step targets a deployment of the standard model instead.

**Decision three: replace the lost retries.** Zero retries also means the SDK no longer resends after overloaded or internal server errors. The wrapper covers connection errors and statuses of 500 and above itself, up to `max_attempts`, which defaults to 3. Any other status error below 500 is raised immediately.

```python
import anthropic

client = anthropic.Anthropic()


def create_message_with_fast_fallback(max_retries=0, max_attempts=3, **params):
    try:
        return client.with_options(max_retries=max_retries).messages.create(**params)
    except anthropic.RateLimitError:
        if params.get("speed") == "fast":
            del params["speed"]
            return create_message_with_fast_fallback(max_retries=max_retries, **params)
        raise
    except (
        anthropic.APIStatusError,
        anthropic.APIConnectionError,
    ) as error:
        if isinstance(error, anthropic.APIStatusError) and error.status_code < 500:
            raise
        if max_attempts > 1:
            return create_message_with_fast_fallback(
                max_retries=max_retries, max_attempts=max_attempts - 1, **params
            )
        raise


message = create_message_with_fast_fallback(
    model="claude-opus-5-5",
    max_tokens=1024,
    messages=[{"role": "user", "content": "Hello"}],
    speed="fast",
)
```